**Briefing for finance teams: Claude in Microsoft Foundry**

A finance team can meet Claude in Microsoft Foundry in two roles, as the group that pays for it and as a group that might use it. This briefing covers both.

*How the spending shows up.* An organization that uses Anthropic's Claude models through Microsoft Foundry finds that usage on its Azure invoice, next to the other services billed there. Anthropic's name for this is consolidated billing, and the benefit that it claims is simpler expense management.

*How the spending relates to an Azure commitment.* MACC stands for Microsoft Azure Consumption Commitment, and Claude models offered in Microsoft Foundry are eligible for it. When an organization holds a Microsoft Azure commitment, its Claude usage counts toward its MACC. The invoice arrangement is stated for Claude usage generally, while the MACC arrangement is stated only for customers that have such a commitment.

*How finance staff might use it.* Financial analysis is one of four use cases that Anthropic presents on its Claude in Microsoft Foundry page, along with coding, customer support and productivity. According to Anthropic, Claude can handle everything from entry-level financial analysis to advanced predictive modeling. The company adds that Claude can connect insights across three kinds of material: regulatory filings, market reports and internal data. These are Anthropic's own claims about Claude in general, and the page attaches no particular model version to them.

*First question to settle.* The team should establish whether the organization has a Microsoft Azure commitment, since that determines whether the MACC arrangement applies.